**Questions and answers on the Zoom plugin's iOS virtual-agent bridge**

*Where is this pattern documented?*
It is in `js-bridge-patterns.md`, an example file under the iOS part of the virtual-agent skill in the Zoom plugin. That plugin is partner-built and lives in Anthropic's knowledge-work-plugins GitHub repository.

*What does the bridge connect?*
It links the Zoom Campaign SDK web content to native iOS code. The JavaScript is kept in Swift strings for injection, and it delivers events by posting to entries under `window.webkit.messageHandlers`.

*When are the native handlers attached to the SDK?*
The script named `exitHandlerScript` waits for a window event, `zoomCampaignSdk:ready`, and then checks for the SDK object. Its opening lines are:

```js
window.addEventListener('zoomCampaignSdk:ready', () => {
  if (window.zoomCampaignSdk) {
```

Inside that check it assigns `window.zoomCampaignSdk.native`.

*What happens if `window.zoomCampaignSdk` is missing at that moment?*
The `if` test fails and the script assigns nothing.

*What shape does the `native` object have?*
It holds an `exitHandler` and a `commonHandler`. Each of the two is an object with a `handle` function.

*Which API suits a trusted route that stays in the app?*
The URL handling policy names `WKNavigationActionPolicyAllow` for trusted in-app routes.

*And when the policy is to use the system browser?*
For that case the pattern uses `UIApplication.openURL`.

*Is an in-app browser required?*
No. The Zoom plugin lists the in-app browser route as optional and gives `SFSafariViewController` as an example of how to provide one.